**Making a multi-question command easier to follow**

Users can lose their way in a Claude Code slash command that asks a series of questions. Four remedies address this. The author can show progress so the user sees how far along the workflow is, insert explanation between one stage and the next, place related questions together, and cut the total number of questions. These recommendations for confusing AskUserQuestion flows are given in the troubleshooting guide of `interactive-commands.md`, within the command-development skill of the plugin-dev plugin in anthropics/claude-plugins-official.